The Usage and Cost Analytics API is the recommended choice for new integrations that need token usage and cost data, and it serves Claude Console and Claude Enterprise organizations alike. The Claude Enterprise Analytics API also has cost and usage report endpoints under `/v1/organizations/analytics/`: `usage_report`, `cost_report`, `user_usage_report`, and `user_cost_report`. Those four are legacy but still supported. The remaining Claude Enterprise Analytics API endpoints are not legacy.